**Q: Deleted the Kubernetes Secret holding my Claude Enterprise MCP tunnel setup token. Token's dead now?**

No, only the stored copy is gone. On a Helm install, this command removes the Secret:

```bash
kubectl -n mcp-tunnel delete secret tunnel-setup
```

If your install has a different name, put it in place of `mcp-tunnel`. Docker Compose installs skip the Secret and this command.

Deleting the Secret leaves the token unrevoked, so anyone who holds it can still add or revoke a certificate authority (CA) on the tunnel until it is revoked or expires. To end that, ask an Owner to revoke it under **Setup tokens** on the tunnel's page. Do this for each setup token that was created for the tunnel.